**Q: Can we call our Claude Enterprise MCP tunnel "test" for now and rename it later? Also, which identifiers will the engineer want?**

Pick the real name now, because a tunnel's name can't be changed later. An Owner enters it in claude.ai after going to **Organization settings > Tunnels** and clicking **Create tunnel**. The organization needs access to MCP tunnels before this step.

The engineer needs two values copied from the tunnel:

* The **Tunnel ID**, which starts with `tnl_`
* The **Domain**, which looks like `abc123.tunnel.anthropic.com`

Both go into the deployment's configuration. For a Docker Compose install, they fill `TUNNEL_ID` and `TUNNEL_DOMAIN` in the `.env` file.